A protected database always leaves a final snapshot in the Terraform deployment of the Claude apps gateway on AWS ECS Fargate. The gateway's store is Amazon RDS for PostgreSQL, and the example module in anthropics/claude-code ties its snapshot behavior to the setting that guards it against accidental deletion. That setting, which defaults to `true`, is `deletion_protection`, and the RDS argument it governs alongside deletion blocking is `skip_final_snapshot`.